By the time Tomás opens his laptop at eight, the online shop he manages has already taken a full night of orders, and he starts each day behind. He would like the thinking about what changed to be done before he sits down.

That overnight gap is what Orion by Gravity says it covers. Orion is a plugin in the Claude marketplace, presented as an autonomous AI analyst. According to its listing, "Orion works 24/7, analyzing trends, uncovering opportunities, and teeing up your next move before you even log in." The claim has three parts: spotting trends, finding opportunities, and preparing a next step. All three are said to happen around the clock, ahead of the user's login. Tomás can try it through the listing's Add to Claude link.